**80% of one customer's bandwidth**

Eighty percent of their bandwidth is how much one accounting software customer said a task had consumed before automation eliminated it. The customer called the feature responsible "life-changing" and was moved to tears in describing it. The figure is a single customer's account, reported in Anthropic's case study, and the feature was the bank reconciliation functionality that Campfire built with Claude.